`user_profile_id` is an argument in the Claude SDKs and in the `ant` CLI that attributes a request to an end customer. Its value is the `uprof_` ID of that customer's user profile, which `POST /v1/user_profiles` returned at registration. Each SDK spells the argument in its own casing. The Python SDK takes it on `client.messages.create`:

```python
message = client.messages.create(
    model="claude-opus-5-6",
    max_tokens=16000,
    messages=[{"role": "user", "content": "Hello"}],
    user_profile_id="uprof_...",
)
```